**What a `.env`-protecting hook catches, and the Windows gap**

The `protect_env_files` hook below, registered in the Python Claude Agent SDK on `PreToolUse` with the matcher `"Write|Edit"`, splits `file_path` on `/` and compares the lowercased last part to `.env`. It denies Write or Edit calls whose path ends in `/.env`, whatever the letter case. On Windows, `file_path` uses backslashes, so a Write or Edit call to `C:\project\.env` is not blocked by this hook.

```python
async def protect_env_files(input_data, tool_use_id, context):
    file_path = input_data["tool_input"].get("file_path", "")
    file_name = file_path.split("/")[-1]
    if file_name.lower() == ".env":
        return {
            "hookSpecificOutput": {
                "hookEventName": input_data["hook_event_name"],
                "permissionDecision": "deny",
                "permissionDecisionReason": "Cannot modify .env files",
            }
        }
    return {}
```